Default thinking is a cost to check on any Claude API request that sets neither `thinking` nor `effort`. If the chosen model's default runs thinking in that case, the request generates extra output tokens, and nothing in the request code points to them. This makes it a hidden output-token line item. An estimate built from code therefore includes a lookup of what the specific model does with both settings omitted, taken from current documentation or the live Models API because such defaults change across releases.